**I'm new to this. What can Claude look up in Teams, and what does each lookup need?**

For work or school accounts, the Microsoft 365 connector gives Claude five read-only Teams tools, each relying on Microsoft Graph permissions:

- `chat_message_search` searches chat and channel messages, using `Chat.Read` and `ChannelMessage.Read.All`.
- `teams_list_chats` lists your chats, using `Chat.Read`.
- `teams_list_teams` lists the teams you belong to, using `Team.ReadBasic.All`.
- `teams_list_channels` lists the channels in a team, using `Channel.ReadBasic.All`.
- `teams_list_channel_messages` reads messages in a channel, using `ChannelMessage.Read.All`.

Those are the main permissions per tool. Chats and channels are covered separately, so revoking the chat permissions leaves channel messages readable unless `ChannelMessage.Read.All` is revoked too.